Multiagent sessions in Claude Managed Agents have one session budget, a hard cap on spend at public list rates, and all threads share it. Individual threads cannot be given caps of their own. Each thread pauses independently of the others, and each thread's consumption is priced at the list price of the model that serves that particular thread before it counts against the common cap.